**The Runway (runway.team) Connector for Claude: Purpose and Scope**

Runway (runway.team) appears on the claude.com marketplace with a one-line statement of purpose: "Automate, coordinate, and monitor your team's mobile app releases." The product offered there is the Runway connector for Claude, an integration that gives AI agents access to the user's own Runway instance.

According to the marketplace listing, the integration supports four kinds of work. A user can ask agents for information about the org, its apps and its releases. A user can have agents take actions that move releases forward. Agents can interact with builds and buckets in Build Distro. The user can also manage their team and organization in Runway through the connector.

The connector presents its functions as named tools. Two groups of tool names correspond to the second and third kinds of work.

Among the tools concerned with releases, the listing names four:

- `create_release`
- `delete_release`
- `create_approval`
- `developer_reject_submission`

Six more tools concern builds and buckets. Three of them have "bucket" in the name: `create_build_bucket`, `get_build_bucket` and `get_bucket_build`. The last two are easy to confuse, because they use the same three words in a different order. A fourth tool, `delete_build`, refers to a build alone. The remaining pair carries "custom_ci_build" in the name and ends in "download": `get_custom_ci_build_artifact_download` and `get_custom_ci_build_additional_file_download`.

Both groups mix verbs. The release group has names that begin with create and delete, plus one rejection tool, while the build and bucket group has one create tool, one delete tool and four get tools.